`claude-sonnet-4-6` is not an evergreen pointer, meaning a name that routes to whichever version is latest or performs best. It keeps identifying the Claude Sonnet 4.6 snapshot for as long as the ID exists. Anthropic does not update the weights or configuration of a model ID after release, and an updated version ships with a new model ID. The same holds for the other dateless IDs of the Claude 4.6 generation and later.